The Waybill.ge plugin for Claude handles two kinds of RS.GE electronic documents: e-waybills and e-invoices. Users can issue them and can also track them, making the requests to Claude in plain language. This is one of several functions the plugin offers for connecting Claude to a company's financial systems in Georgia, and it appears first in the plugin's Claude marketplace listing.